**The Agent SDK loop with no limits set**

The Claude Agent SDK's agent loop, when given neither a turn limit (`max_turns` / `maxTurns`) nor a budget limit (`max_budget_usd` / `maxBudgetUsd`), runs until Claude finishes on its own by producing output with no tool calls. For well-scoped tasks this is fine. On open-ended prompts such as "improve this codebase", the loop can run long. This applies to both the Python and TypeScript SDKs.